**Q: I'm fairly new to running Claude on Azure and honestly not sure which model to pick or how to get it set up. Does the "Building agents for production" webinar help with that?**

It covers both. "Claude in Microsoft Foundry: Building agents for production," an on-demand webinar on claude.com, teaches how to choose the right Claude model by weighing your use case, your performance requirements and your budget. It also teaches how to deploy and authenticate models quickly using Microsoft Foundry and Microsoft Azure. Keep its audience in mind, though: the session is meant for developers and architects who are past the experimentation stage and ready to take a Claude-powered agent into production.